When individual recording is enabled in a Zoom Video SDK for Web session, participants must consent. The Zoom plugin's React example in anthropics/knowledge-work-plugins asks them with this dialog:

```typescript
{showConsent && (
  <div className="consent-dialog">
    <p>The host would like to record this session. Do you consent?</p>
    <button onClick={acceptConsent}>Accept</button>
    <button onClick={declineConsent}>Decline</button>
  </div>
)}
```

Here `acceptConsent` awaits `recordingClient.acceptIndividualRecording()` and `declineConsent` awaits `recordingClient.declineIndividualRecording()`; both then close the dialog through `setShowConsent(false)`. An app learns that consent is being requested by listening to the `individual-recording-change` event.